`role: "system"` messages, user messages and `tool_result` blocks are the three places for file content appended to a Claude API conversation, which is how a harness adds files without editing history and breaking the preserved-thinking prefix check. The choice follows trust. A `role: "system"` message holds a file only if the developer alone controls it. A user message can hold a file that the user expects Claude to follow. A `tool_result` block is the only place for a file or stored memory that the user wouldn't expect Claude to trust, and this covers its first version too.